**Decision guide: reading startup log text when Managed Agents risk detection is absent**

On a self-hosted Claude Managed Agents server, risk detection (the checks that review sessions and flag high-risk ones) can be missing from the console for several reasons. The startup log identifies some of them.

| Startup log text | Cause | Action |
| --- | --- | --- |
| `risk_detection.serve stays off` | The server is set up for several tenants, or to reject calls with no workspace. | Risk detection is off in this setup. |
| `the database has not applied` | The migration must run again. | On Kubernetes, apply the change, which runs it. On Docker Compose, run `docker compose up -d` and then `docker compose restart cma-server`. Elsewhere, run `cma-server migrate` and restart the servers. |
| `lacks privileges` or `could not be checked` | The servers' database role needs privileges on the new tables. | On Kubernetes, set `migrate.grantTo` in the values file to the role's name and apply the change. |

The privileges fix differs if you run `cma-server migrate` by hand. Name the servers' role in `CMA_STORE__MIGRATE_GRANT_TO`, execute the command as the role that owns the tables, and restart the servers afterward.

If none of these strings appears, four other causes remain:

- **Your own authorization service.** Using one turns risk detection off.
- **The release.** The server needs a release that includes risk detection, so upgrade if yours doesn't.
- **The setting.** Remove `risk_detection.serve` from the settings file if it's `false`, and apply the change. On Docker Compose, also delete a `CMA_RISK_DETECTION__SERVE` line from `.env` if there is one, then restart.
- **A proxy.** Confirm that each proxy passes `/cma-server/console/features` with the `Authorization` header that the caller sent.